A rule that blocks just one part of a memory store, or of another resource, needs widening ahead of some self-hosted Claude Managed Agents rollbacks. Change it so that the entire resource is denied. The reason is that releases 0.18.0 and earlier consult your own authorization service only at the level of complete resources.